After several rounds of changes, Oluwaseun decides that an earlier draft of his system explainer was clearer than the latest one. He built the page with Claude Code and has already given the link to the new hires he mentors. He also can't remember where he left a dashboard he made earlier.

Both pages are artifacts, the live, shareable web pages that Anthropic announced for Claude Code on June 18, 2026. Every publish of an artifact is a new version at the same link, so the address his new hires hold has stayed the same through all the revisions. Version history lets him restore at any time, which is how he gets the clearer draft back. For the missing dashboard there is the gallery, where a user can browse and manage all the artifacts they have made.